After submitting 900 survey comments to Claude together, a market researcher paired the replies with her spreadsheet rows by position, first reply to first row. The labels ended up beside the wrong comments.

She used a Message Batch on the Claude API, and batch results can arrive in any order. The reliable link is `custom_id`, the ID she gave each request, which comes back with its result. In the Python SDK, with `client` as an `anthropic.Anthropic()` client and `batch` as the value returned by `client.messages.batches.create()`, the code below checks the status once a minute, stops when `processing_status` is `ended`, and stores every result under its ID:

```python
import time

while True:
    batch = client.messages.batches.retrieve(batch.id)
    if batch.processing_status == "ended":
        break
    time.sleep(60)

results = {}
for result in client.messages.batches.results(batch.id):
    results[result.custom_id] = result.result
```

She can then look up any comment's result by its ID. The loop may run for up to 24 hours.